Bookings, free times, missed visits, clients who are due, reviews, offers, posts and the first days with a new salon are gathered under one front desk manager role in Beauty Salon CRM by MakeBox. The plugin, listed in the Claude marketplace, provides this role for hair, nail, lash and barber salons and calls it salon-front-desk.